**Migrating a Claude classifier that relied on prefill**

Suppose an application sorts support tickets into a fixed set of labels, and it used to steer Claude by starting the final assistant message itself. That approach, prefill, stops working from Claude 4.6 models and Claude Mythos Preview onward. To keep classifying, the developer can put the valid labels into an enum field of a tool. The other choice is structured outputs, the feature designed to make Claude's responses follow a given schema.